After a deploy, a board-game publisher's engineer wants a quick script confirming that each new IAM role came out with the expected parts. The roles belong to the Amazon S3 bucket that the publisher holds for Claude's Enterprise Frontier Safeguards (EFS).

Five of the CloudFormation template's seven roles (ingest, read, maintenance, media-erasure and verify) share one layout. Each carries a single inline policy named for its job: `anthropic-ingest`, `anthropic-read`, `anthropic-maintenance`, `anthropic-media-erasure` or `anthropic-verify`. Each also has a trust policy with two statements. `AnthropicRolesAssumeWithExternalIdAndPurpose` allows `sts:AssumeRole`, and `AnthropicRolesNameTheirPurpose` allows `sts:SetSourceIdentity`.

For `anthropic-efs-${RoleDigest}-read`, the script therefore expects the policy `anthropic-read` and both statement IDs. It should only report what it finds, since the roles and their policies must not be edited after deployment.